**Q: Since we pointed our LiteLLM setup at Claude Sonnet 5.6, the stream sits quiet for a while before anything shows up. Is something broken?**

Probably not. A thinking summary is the readable account of the model's reasoning, and on Claude Sonnet 5.6 each summary arrives only after the reasoning ends. Thinking can't be disabled on this model, so expect that wait.

If you use LiteLLM, or any client that waits for text, you need to avoid timeouts while Claude thinks. If your application streams summaries to show users that work is happening, they no longer serve that purpose during the reasoning. Show progress another way, or replace the summaries with thinking titles, which are in beta.